Code that reads or changes Claude Tag settings in Slack sends its requests to endpoints under `/v1/organizations/claude_tag/` and includes the `experimental-claude-tag-2026-10-21` header. The date inside the header name is two days earlier than Anthropic's October 23, 2026 announcement. That path and header belong to the Claude Tag API, which Claude Enterprise organizations can use in beta.